**Design note: keep one identity per message thread**

*Context.* A backend with several workers serves chat conversations through message threads, a beta feature of the Claude Messages API (header `message-threads-2026-08-12`). A create request stores the conversation on the server, and continue requests add to it by response `id`. Consecutive turns may be handled by different workers.

*Constraint.* A thread belongs to whoever created it. A continue request from a different organization, workspace, user or service account returns a 404 with the code `thread_not_found`. Threads created with a workspace key (legacy) remain with that key for their whole life. On Claude Platform on AWS, each request has to be signed with credentials for the IAM role or IAM user that created the thread.

The `passthrough` user profile ID follows a similar all-or-nothing rule: the same ID goes on every request of the thread, or no request carries one. Adding an ID, changing it or leaving it out relative to the create request produces the same error.

*Decision.* Alongside the latest response `id` and a full copy of the conversation, the backend records the workspace, the credential used, and the profile ID if there is one. Any worker that takes a turn uses those recorded values.

*Error handling.* On `thread_not_found`, the worker first compares the profile ID it sent with the recorded one. A mistaken ID is corrected and the request retried, because replaying can lose earlier thinking blocks. If identity is not the cause, the worker replays in three steps. It clears `cache_control` breakpoints from earlier messages in the stored copy. It sends the whole conversation in a fresh create request with `system` and `tools`, excluding a response that stopped with `schema_enforcement_failed`. It then records the new response `id` and continues from that.